# How to adopt Claude Fable 5.2 for a screen-driving agent

An agent that operates a desktop through computer use needs four checks before it runs on Claude Fable 5.2.

1. **Confirm the organization's retention setting.** Fable 5, 5.1 and 5.2 return a 400 on every request when the organization uses zero data retention (ZDR) or retention below 30 days. Mythos 5/5.1/5.2 share the rule, as does Claude Opus 5.6 unless authorized. No payload change helps. Either the user decides to turn retention on, or the agent uses a model such as `claude-opus-5-5`, which lacks the requirement.

2. **Pick the tool type by platform.** Anywhere except Amazon Bedrock, Claude Fable 5.2 and Claude Mythos 5.2 reject the older tool with a 400 `does not support tool types: computer_20251124`. Declare the toolset instead:

   ```json
   {"type": "computer_toolset_20260801"}
   ```

   It takes no `name`, no display size and no beta header. Update the agent loop to handle member tool calls. The same replacement applies on Claude Opus 5.6 and Claude Sonnet 5.6, and on Claude Opus 5.5 on the Claude API.

3. **Delete any `disabled` thinking setting.** Code from Opus 4.8 or Opus 4.7 may send `thinking: {type: "disabled"}`, which those two models accept. Fable 5, 5.1 and 5.2 give a 400 for it, so omit the `thinking` parameter entirely.

4. **Find code that rewrites past turns.** Replaying edited history with thinking blocks fails on Claude Fable 5.2 for every account, with `Invalid signature in thinking block ... bound to a different conversation`. Claude Mythos 5.2, Claude Opus 5.6 and Claude Sonnet 5.6 match it. Claude Fable 5.1, Claude Mythos 5.1, Claude Opus 5.5, Claude Sonnet 5.5 and Claude Haiku 5.5 raise the error under preserved thinking.